A small studio hosts an agent that sorts bug reports for its game, using Docker Compose. During an upgrade the developer added a key to protect stored secrets. He later returned to the older version, and the log reads `no encryption key is configured`.

The old release of self-hosted Claude Managed Agents needs the key that was added during the upgrade. A server with a key can't use unencrypted secrets, so the fix also encrypts any that remain:

1. Copy the `CMA_STORE__CREDENTIALS_ENCRYPTION_KEY` line from the new `.env` into the old `.env`.
2. Run `docker compose down` in the old Compose directory.
3. From the new Compose directory, start the server with `docker compose up --build -d cma-server`, and encrypt the secrets with the `reseal` command of the `cma-server` binary.
4. Redeploy the old release.